Ports 8002, 3002 and 3102 belong to the telecom demo (ACME Mobile) in anthropics/commerce-agents: 8002 serves the API, 3002 the storefront and 3102 the merchant portal. Which web app comes up depends on a flag. With no flag you get the storefront, with `--merchant` you get the portal, and with `--all` you get both on top of a single API. The script that takes these flags is `scripts/run_demo.py`, and the following command launches everything:

```bash
python scripts/run_demo.py telecom --all
```